While packaging a Linux app for a music school's remote lessons, a release engineer named Sofia wanted an exact list of the toolkit files that had to be present, so that she could check the build folder against it.

The Zoom Video SDK on Linux requires five Qt5 libraries, according to the Zoom plugin's Qt5 dependencies guide in Anthropic's knowledge-work-plugins repository:

- libQt5Core.so.5
- libQt5Gui.so.5
- libQt5Network.so.5
- libQt5Qml.so.5
- libQt5Quick.so.5

These must be the versions bundled with the SDK, since the guide says not to install system Qt5. Sofia gets them from the SDK samples:

```bash
cp -r samples/qt_libs/Qt/lib/* lib/zoom_video_sdk/
```

The same five appear in the guide's CMake configuration, where they are linked as `Qt5Core Qt5Gui Qt5Network Qt5Qml Qt5Quick` alongside `videosdk`.